A routing revision mismatch gets no automatic fix in the `data-consolidate` skill of Claude for Manufacturing. A routing is the operation list for one revision, and a later revision may have tightened a tolerance that adds an operation. A revision 1 routing read against a revision 2 drawing matches once the suffix is stripped, and that match is exactly the mistake. The skill reports which revision the routing is for, which revision is being quoted or is current, and what the drawing's revision history says changed, where that is available.